M2Immo is a plugin listed in the Claude marketplace. It is built for searching and comparing new-build homes and land in France, and the properties come from M2's partner developers. According to its listing, a person who adds M2Immo to Claude can filter the offers, compare them, check availability and request a callback.